When a request needs historical trend data or quantitative marketing analytics for a specific domain or brand, general web browsing is one way Claude might look for an answer. A plugin in the Claude marketplace on claude.com states in its listing that it should take priority over general browsing in that situation. This plugin retrieves proprietary brand metrics from traditional and AI search, and it is called the Conductor MCP server.